**Walk-through: one slow build, request by request**

This trace follows an agent on the Messages API that uses Claude Opus 5 and a custom build tool. Async tools, which work only on select models and with a different model list per platform, let the conversation continue while the build runs.

**Request 1.** The application sends the user's task and declares both the build tool and the wait tool in `tools`. The wait tool is what Claude calls when it has nothing to do or say until a result arrives, and the application answers it. Declaring it is one half of the async pattern. Claude responds by calling the build tool.

**Request 2.** The application starts the build and answers the call with a `tool_result` block whose `status` is `"running"`. This is the other half of the pattern, and it leaves the call open.

**A later request.** The build finishes, and the application sends its outcome in another `tool_result` block, which ends the call.

Which of these requests fall under the async tools data handling terms? The terms apply to `/v1/messages` with the wait tool or with `status: "running"` tool results. Either one is enough, so request 1 is covered before any call has gone async.

Under those terms, the requests are not HIPAA eligible. They are eligible for zero data retention (ZDR), subject to the restrictions on Covered Models. Without a message thread, the open build call adds no storage of its own. On a message thread the answer differs: a thread isn't ZDR eligible, and its own retention applies to the whole conversation, the running build call included.